Five minutes is the freshness limit when an SDK checks a Claude Managed Agents (beta) webhook: a payload older than that produces an error, just as a bad signature does. Signature verification and event parsing come together in one call, applied to a delivery that always includes the `webhook-id`, `webhook-timestamp` and `webhook-signature` headers. Go names that call `Unwrap()`, Rust names it `verify()`, and the remaining SDKs use `unwrap()`. C# is the exception among the SDKs and isn't covered by this helper.